For work on shifts in a Planday account, Claude has five tools whose names refer to listing shifts, creating a draft, assigning, publishing drafts and approving a swap. Their exact identifiers are `list_shifts`, `create_draft_shift`, `assign_shift`, `publish_draft_shifts` and `approve_shift_swap`. All five come with Planday, the early-access integration found in the Claude marketplace on claude.com.